**Q: What does SK Telecom's customized Claude model actually do in its support operations? I'm curious about the concrete tasks.**

Eric Davis, Vice President of SK Telecom's AI Tech Collaboration Group, described two kinds of work in Anthropic's July 10, 2024 announcement of Claude 3 Haiku fine-tuning in Amazon Bedrock. The fine-tuned model takes customer call logs and generates topics, action items and summaries from them. It also, in his words, "breaks down complex customer issues into manageable steps for better problem-solving." SK Telecom, one of South Korea's largest telecommunications operators, had embedded the model in its customer support operations.